**Q: Our QA lead says the TestDino MCP server is read-only and covers just automated results. True?**

That is mistaken on both counts. The TestDino MCP server, which connects AI coding agents to TestDino data, also supports manual testing work, and it can create and update records. For manual testing, it creates and updates manual test cases, suites and runs, including per-case results. For releases, it lists, inspects, creates and updates releases or milestones. For exploratory sessions, it creates and tracks exploratory testing sessions. TestDino's example prompts include these write actions:

```text
Create a manual test case in TestDino for checkout
Mark TC-156 as passed in RUN-12
```